`connection_status.type` set to `connected` reports an active connection between a customer's Claude organization and your app's user profile, and nothing further about billing. In Claude Platform OAuth linked billing (beta), that value from `GET /v1/user_profiles/{id}` carries no promise that a given request will bill the customer. A status check therefore can't replace error handling: every request that bills a customer must be ready for the `403` codes and for the two `402` billing errors.